One million output tokens generated at fast speed cost $80 USD on Claude Fable 5.2 or Claude Mythos 5.2, $50 on Claude Opus 5 (research preview), and $40 on Claude Opus 5.6 or Claude Opus 5.5. The matching prices for a million input tokens are $16, $10, and $8. Those are the rates for fast mode, requested with `speed: "fast"`. An exception is Claude Models on Google Cloud (Google managed), because Google Cloud decides fast mode pricing on that platform.